**Turning a group of Common Room contacts into an action**

A seller who wants to take a segment, a filter, a list of named people or everyone showing a signal and do something with them has several possible actions: enrollment in a sequence or Salesforce campaign, a spot on a call list, or an export to the CRM. Building, cleaning and previewing the audience first, reporting an outcome per contact, and looking back at previous runs are all handled by one skill. It is contact-actions, part of the partner-built Common Room plugin in anthropics/knowledge-work-plugins.